**Before, during and after a chained Zoom provisioning run**

Chaining Zoom user creation with meeting creation calls for care at each stage. Before any API call, input such as the email format should be validated. During the run, every operation should be logged to help with debugging and audit. If a later step fails, rollback logic should clean up what earlier steps created. These recommendations are among the best practices in the partner-built Zoom plugin's guide titled "User and Meeting Creation Chain".